A developer testing a Claude-powered crossword hint generator has a model judge that scores each hint and writes a sentence of reasoning. He has been pasting both into a single string and is unsure what the eval report can read.

The `results.jsonl` file in the `/claude-api build-eval` layout gives the score its own field. `grade` accepts three forms: a bool, a number, or a `{metric_id: number}` dict. Judge reasoning goes in an optional sibling field, `explanation`, shaped as `{metric_id: str}` and meant for judge rubrics.

```json
{"grade": {"fairness": 1.0},
 "explanation": {"fairness": "The hint does not reveal the answer."}}
```

Here `fairness` is a metric id the developer chose. A single-metric eval can use a bare bool or number. Once more than one quality metric is tracked, the dict form is required.